On weekends, a hobbyist programmer maintains a backyard weather station. Each time she scripts a call to Claude, she re-explains how to clean the sensor readings, how her monthly summary document is laid out, and how she names and deploys her small services. She assumes that packaging such habits is a feature for companies.

Agent Skills on the Claude API serve personal work as well. A Skill is an organized folder of instructions, scripts and resources. Individuals build them for custom document templates, for specialized data pipelines, and for their own code generation or deployment conventions, which covers all three of her chores.

She writes a `SKILL.md` with `name` and `description` frontmatter, uploads the folder, and names it in a `"type": "custom"` entry under `container["skills"]` alongside the code execution tool. Skills run in a container without network access, so her pipeline cannot call external APIs from there.